**Q: New to the Zoom plugin's macOS Meeting SDK skill. What do I read first?**

Begin with `macos.md`. The `zoom-meeting-sdk-macos` skill, part of the partner-built Zoom plugin in anthropics/knowledge-work-plugins, puts that file first in its "Start Here" list of nine supporting files. Two concept files come next, `concepts/lifecycle-workflow.md` and `concepts/architecture.md`. After those, `examples/join-start-pattern.md` gives the join/start example pattern, and `scenarios/high-level-scenarios.md` covers high-level scenarios.

Three reference files follow: `references/macos-reference-map.md`, `references/environment-variables.md` and `references/versioning-and-compatibility.md`. The ninth and final entry is `troubleshooting/common-issues.md`, which deals with common issues. The skill's own SKILL.md is short and mostly points to these files.